Mandatory deny paths in Anthropic Sandbox Runtime (srt) are sensitive files and directories that are always blocked from writes, including when they sit inside an allowed write path. They apply automatically, with no entry in `denyWrite`, and serve as defense-in-depth against sandbox escapes and configuration tampering. With `allowWrite: ["."]` configured, a write to `.bashrc` still fails:

```bash
$ srt 'echo "malicious" >> .bashrc'
/bin/bash: .bashrc: Operation not permitted
```

Writing to `.git/hooks/pre-commit` fails the same way.